Months after a colleague connected a customer-support ticket system to Claude Enterprise, a new engineer is asked to change a setting. She finds `values.yaml` in the repository but no note of which chart was installed, and she has to hunt for it.

A small step at install time avoids this. After installing the MCP tunnel chart, whether by Helm, Argo CD or `kubectl apply`, record the chart version and the chart digest beside `values.yaml`. Each later change needs them. Both appear in the chart reference that the Helm commands use:

```text
oci://us-docker.pkg.dev/anthropic-public-registry/charts/tunnel:<chart-version>@<chart-digest>
```

With the two values stored next to the values file, whoever makes the next change has the verified chart's identity and its configuration together.